Listing plugins in a Claude Enterprise organization can produce more results than the number passed in the request. This happens where the SDK or the `ant` CLI retrieves additional Plugins API pages on the caller's behalf, because the number governs the size of each page and does not cap the total. The parameter in question is `limit`, which appears as `.limit()` in Java and Rust and as `Limit` in C# and Go.